The Per-Protocol (PP) population in Anthropic's clinical-trial-protocol skill (anthropics/healthcare) is made up of participants who completed the study per protocol without major protocol deviations. To be included, a participant must have received a set percentage of planned intervention doses (the skill's example is ≥80%), completed all required efficacy assessments, and had no major deviations affecting efficacy. The protocol must specify what constitutes a major deviation. PP is used for supportive efficacy analysis and estimates the treatment effect under ideal adherence.